Noor, a consultant inheriting a sprawling codebase, has a job too big for one conversation to coordinate and is wondering how to get Claude Code to split it across many agents.

She needs a dynamic workflow, a JavaScript script that Claude writes and a runtime executes in the background. It is available on all paid plans; on Pro she enables it from the Dynamic workflows row in `/config`. Claude can write one in two ways. She can request it in a prompt, using her own words or the keyword `ultracode`. Or she can set `/effort ultracode`, after which Claude plans a workflow for every substantive task in the session.

A third route needs no new script: she can run an existing workflow command, either the bundled `/deep-research` or one she saved earlier.